Extend, the Claude marketplace plugin with the tagline "Turn documents into structured data," includes three tools whose names concern evaluation. They are `create_evaluation_set`, `add_evaluation_items` and `delete_evaluation_item`. Going by the names, the first creates an evaluation set, the second adds evaluation items, and the third deletes an evaluation item. The add tool's name uses the plural "items," while the delete tool's name uses the singular.